Marcus leads a four-person team building a Go backend for a recipe website. He wants everyone, including the automated build, to start from the same named release of the library that they use to reach Claude. So far he has been pasting "grab whatever is newest" into the team chat, which names no version at all.

The Anthropic SDK for Go, which provides access to the Claude API from Go applications, can be added explicitly as a dependency with a version attached to the command:

```sh
go get -u 'github.com/anthropics/anthropic-sdk-go/v2@v2.27.0'
```

The part before the `@` is the SDK's path, including its `/v2` suffix, and the part after it selects release v2.27.0. Marcus can put this exact line in the team's setup notes, along with the SDK's requirement of Go 1.25 or later.